**Q: I'm moving my API calls to Claude Opus 5. How do I switch thinking on, and what token budget should I choose for it?**

You don't need to do either. On Claude Opus 5, thinking (Claude's step-by-step reasoning before its final answer) is on by default, and it is adaptive: Claude decides dynamically when to think and how much. There is no token budget to pick. If you want influence over the depth of reasoning, use the `effort` parameter inside `output_config` instead of looking for a budget. In the Python SDK, these are the relevant arguments to `client.messages.create`, with `"display": "summarized"` added so that the reasoning text comes back:

```python
thinking={"type": "adaptive", "display": "summarized"},
output_config={"effort": "high"},
```